**Q: What does the report from an ai-governance-legal policy sweep look like?**

The `policy-monitor` skill of the ai-governance-legal plugin (anthropics/claude-for-legal) supplies a template whose title and summary lines read:

```markdown
# AI Policy Monitor — Sweep Report

**Date:** [date]
**Outputs scanned:** [N files] | **New since last sweep:** [N files]
**Gaps found:** [N] REQUIRED | [N] ADVISABLE
```

Five headings follow: REQUIRED updates, ADVISABLE updates, No action needed, Use case registry sync and Next steps. REQUIRED marks gaps where the policy misrepresents current practice, and ADVISABLE marks gaps where it is silent. "No action needed" lists scanned outputs with no gaps. "Use case registry sync" suggests entries for use cases approved since the last sweep that aren't yet in the registry.